**Troubleshooting guide: plugins blocked in the Claude desktop app**

This guide applies to organizations on Claude Team or Enterprise plans whose members find that plugins do not work in the desktop app.

**Is the problem in Cowork or the Code tab?** Both are covered by the same rule. When an organization on a Team or Enterprise plan has Skills switched off, Claude now blocks plugins in the desktop app as well, and that includes Cowork and the Code tab.

**Are Skills off for the organization?** If so, the fix is an organization-level setting. An owner opens Organization settings and turns Skills on, which keeps plugins working. A Help Center article lists the steps.

**Is the Plugins page missing?** That is a separate matter from the Skills rule. The Plugins page is Claude's single page for finding, adding, and managing skills, connectors, and plugins. The claude.com changelog says it began rolling out to Team plans, with Enterprise plans following in the coming weeks, so an Enterprise member may not have seen it yet at the time of that announcement.

**What does the page look like once it appears?** It offers search and an Add option, with tabs for all, connectors, skills, and other.